A developer at a legal technology firm is sending Anthropic's Claude for Legal project a script that someone else wrote. He knows it must be labeled as another person's work, but he is unsure what the label should say.

The wording appears in section 7 (Third-Party Work) of the Claude for Legal Individual Contributor License Agreement v2.2. Work that is not the contributor's original creation is to be conspicuously marked as:

"Submitted on behalf of a third-party: [named here]"

The third party's name goes where the bracketed placeholder stands. Marking is one of several conditions in section 7. The developer also submits the script to Anthropic, PBC separately from any Contribution of his own, and he identifies the complete details of its source and of any license or other restriction he is personally aware of.